Claude's Excel Skill (`xlsx`) calls for a different approach when a dashboard is complex, according to the Claude Cookbook notebook "Claude Skills for financial applications" (October 15, 2025, using `claude-sonnet-5-5`). It gives three recommendations: create multiple focused files instead of one complex file, such as `financial_pnl.xlsx`, `balance_sheet.xlsx` and `kpi_dashboard.xlsx`; use the pipeline pattern, which creates and enhances files sequentially; and combine files programmatically with pandas or openpyxl if needed.